Ruth has been treasurer of her community choir for twenty years and still collects dues by paper check. A younger member suggested moving to an online service that an AI assistant could also work with, and Ruth asked what that service actually is and whether it replaces what she does now.

The PayPal connector listing in the Claude marketplace gives a short description she can use. It describes PayPal as a global online payments system that supports online money transfers. The listing also says PayPal serves as an electronic alternative to traditional paper methods like checks and money orders, which speaks directly to the checks Ruth collects today. The same listing presents the PayPal MCP server, which enables AI agents to interact with the PayPal platform and can be added to Claude.